# Code Review: A Shell Script That Redacts a Memory Version on Amazon Bedrock

The script under review calls Redact a Memory Version, a beta endpoint of the Claude API on Amazon Bedrock. A memory version is one entry in a memory's history inside a memory store. The author's draft began with these two assignments, which are swapped:

```bash
MEMORY_STORE_ID=memver_011CZkZBJq5dWxk9fVLNcPht
MEMORY_VERSION_ID=memstore_01Wf3kQ8tZxB2mVr7HcJ4aNd
```

**Comment 1: IDs.** The prefixes give the mistake away. The `memory_store_id` path parameter names the store holding the version and starts with `memstore_`. The `memory_version_id` parameter names the version being redacted and starts with `memver_`. Both are strings.

**Comment 2: authentication.** The draft signed the request but left out the session token. The reference request uses AWS SigV4 for the `bedrock` service with three credentials: an access key ID, a secret access key, and a session token sent as `x-amz-security-token`. It targets the regional host `https://bedrock.$AWS_REGION.amazonaws.com`.

**Comment 3: headers.** The author asked whether `anthropic-version` (a string) and `anthropic-beta` (an array of AnthropicBeta values) are mandatory. Both are optional on this endpoint. The reference request sends them as `2026-10-21` and `managed-agents-2026-04-01`, so the revision does too.

**Comment 4: body.** None is needed. The call is a bare POST.

The revised script:

```bash
MEMORY_STORE_ID=memstore_01Wf3kQ8tZxB2mVr7HcJ4aNd
MEMORY_VERSION_ID=memver_011CZkZBJq5dWxk9fVLNcPht

curl https://bedrock.$AWS_REGION.amazonaws.com/anthropic/v1/memory_stores/$MEMORY_STORE_ID/memory_versions/$MEMORY_VERSION_ID/redact \
    -X POST \
    -H 'anthropic-version: 2026-10-21' \
    -H 'anthropic-beta: managed-agents-2026-04-01' \
    --aws-sigv4 "aws:amz:$AWS_REGION:bedrock" \
    --user "$AWS_ACCESS_KEY_ID:$AWS_SECRET_ACCESS_KEY" \
    -H "x-amz-security-token: $AWS_SESSION_TOKEN"
```